**Widening or narrowing the list of Claude Code sessions**

When a wanted conversation is missing from the Claude Code session picker, it may belong to another worktree or project. To include every worktree of the current repository, press `Ctrl+W`, a shortcut that appears only when the repository has multiple worktrees. To include every project on the machine, press `Ctrl+A`. If the list is too long instead, `Ctrl+B` limits it to the current git branch. Each of the three is a toggle that is undone by pressing it again.